**Q: Two of our AWS repos name Claude Haiku 4.5 differently. One string is short, the other starts with "global" and ends in "v1:0". Is one of them a typo?**

Both can be valid, because Claude Haiku 4.5 has a separate ID for each of the two Bedrock offerings. On Amazon Bedrock, the ID is the short one, `anthropic.claude-haiku-4-5`. On Amazon Bedrock (bedrock-runtime), the endpoint that serves the InvokeModel and Converse APIs, it is `global.anthropic.claude-haiku-4-5-20251001-v1:0`. Check which of the two each repo talks to and match the string to it. A repo calling `bedrock-runtime` should carry the long ID with the `global.` prefix, the date and the `-v1:0` suffix.